**Where's my workspace ID for Claude Platform on AWS, and how do I know I copied the right string?**

Check the prefix. A workspace ID is `wrkspc_` followed by an alphanumeric identifier, so a value without that start is something else.

You can look it up in two places: under **Workspaces** on the **Claude Platform on AWS** service page in the AWS Console, or in the Claude Console. If you haven't made a workspace yet, finish the Anthropic organization setup first. Once that is complete, the AWS Console prompts you to create one. Keep the ID handy, because you need it before making API calls.